**A minimal profile with `bootstrapUrl`**

Devices running Claude Desktop on third-party (3P), the app's managed third-party inference mode, can be given a profile that holds nothing but `bootstrapUrl` plus, optionally, `bootstrapOidc` or request headers. The actual settings stay off the profile. They are served over HTTPS by an endpoint the organization runs, which answers at sign-in with a configuration specific to whoever signed in. That endpoint is the bootstrap server, one of three configuration delivery models.